**Which SDK client signs Bedrock requests with SigV4**

For a bike-share operator's support tool, the AWS administrator issued no token at all, only an access key ID, a secret key and a session token. The developer cannot see how to make the standard Anthropic client use them. Against Claude in Amazon Bedrock (the `bedrock-mantle` endpoint), the standard client supports bearer tokens only. Signing with SigV4, the AWS request-signing method, requires the Bedrock Mantle client:

| Language | Client |
| --- | --- |
| Python, TypeScript | `AnthropicBedrockMantle` |
| C# | `AnthropicBedrockMantleClient` |
| Go | `bedrock.NewMantleClient()` |
| Java | `BedrockMantleBackend` |
| PHP | `MantleClient` |
| Ruby | `Anthropic::BedrockMantleClient` |
| Rust | `bedrock_mantle::Client` |

When no credentials are passed at creation, the client's AWS credential chain includes `AWS_ACCESS_KEY_ID`, `AWS_SECRET_ACCESS_KEY` and `AWS_SESSION_TOKEN`, although `AWS_BEARER_TOKEN_BEDROCK` takes priority when set.